**The prefill `The answer is (` on Claude Opus 4.5**

The prefill `The answer is (` is a final `assistant` message that Claude Opus 4.5 continues in a Messages API call. It stops right before the option letter, so Claude writes the letter first. Because one letter is enough, this Python request sets `max_tokens` to `1`:

```python
question = "What is Latin for ant? (A) Apoidea, (B) Rhopalocera, (C) Formicidae"
message = anthropic.Anthropic().messages.create(
    model="claude-opus-4-5-20251101",
    max_tokens=1,
    messages=[
        {"role": "user", "content": question},
        {"role": "assistant", "content": "The answer is ("},
    ],
)
```

The response ends after one token, so it reports `stop_reason: "max_tokens"`. Longer answers need a higher `max_tokens`.